**A code reviewer insists the Claude Messages API rejects any conversation that doesn't strictly alternate roles and open with the user. Is she right?**

She is describing rules that Anthropic loosened on October 8, 2024. Two things changed in the Messages API that day. First, back-to-back messages with the same role stopped causing an error: consecutive `user` messages, or consecutive `assistant` messages, were combined into a single message instead. Second, the first input message no longer had to be a `user` message.

Keep in mind that the change was a merge. Two `user` messages sent in a row were treated as one message after that date, so they did not stay separate turns.